**Q: If my skill has a rule the agent must never break, is writing it clearly in the skill text enough under the single-agent-loop-kit's checklist?**

It isn't enough. The skill-shipping checklist in `CONTRIBUTING-skills.md`, a template in anthropics/single-agent-loop-kit, requires that "Hard limits are enforced in tools, not only written in the skill." You may state the rule in the skill, but a tool has to enforce it. Moving the rule into the system prompt doesn't satisfy the checklist either, because another item says the skill adds nothing to the system prompt. In this template the system prompt belongs to the central agent team, and nobody else edits it. A skill that misses either condition is not ready for review.